`threaded = False` ends the use of message threads for one conversation in the hand-written Python pattern, and nothing sets it back. Message threads are the Claude Messages API beta that holds a conversation server-side for a short time. The assignment happens on `thread_unsupported_request`, from a create or a continue request, and on `thread_not_found` from a continue directly after a replay (a full resend into a new thread):

```python
# in the continue request's handler
if code == "thread_unsupported_request" or (code == "thread_not_found" and replayed):
    threaded = False
```

The failed turn goes out again immediately without `thread`, as do all later turns.